**Q: Does a model that refused still eat into my rate limits, or is a decline a freebie?**

It still counts. Server-side fallback, a beta feature in which the Claude API retries a refused request on another model, applies rate limits per attempt. If `claude-fable-5` declines and `claude-opus-4-8` answers, both attempts ran, so each one draws on its own model's limits.

An attempt that a rate limit blocks is handled differently. It uses no tokens, yet it is counted as one request.

A turn served by sticky routing, which sends a conversation directly to the fallback model that answered earlier, counts only against that fallback model's limits.